**Where to check remaining credit and limit an organization's spending**

A tenant administrator in Claude for Government may need to know how much credit is left in a funding pool, how much lapsed without being spent since the last time credit was added, or how to keep one organization from drawing too much. All three needs are met in one place. Available balances, expired unspent credit and per-organization spend caps for every billing account are found on the Billing page of the tenant admin area.